**Q: I'm new to this SDK. What are the basic calls in Go for starting a Bedrock session, looking it up later and changing it?**

You need three methods on the beta resource `client.Beta.Bedrock.Sessions` in the Anthropic Go SDK. `New` creates a session with POST /v1/sessions. `Get` fetches one with GET /v1/sessions/{session_id}. `Update` changes one with POST /v1/sessions/{session_id}. Every one of them returns `*anthropic.BetaManagedAgentsBedrockSession` and an `error`.

`New` takes only a context and params, while `Get` and `Update` also take the session ID as a string.

```go
// newParams is an anthropic.BetaBedrockSessionNewParams
session, err := client.Beta.Bedrock.Sessions.New(ctx, newParams)

// query is an anthropic.BetaBedrockSessionGetParams
session, err = client.Beta.Bedrock.Sessions.Get(ctx, sessionID, query)

// updateParams is an anthropic.BetaBedrockSessionUpdateParams
session, err = client.Beta.Bedrock.Sessions.Update(ctx, sessionID, updateParams)
```